The `anthropic_beta_skills` data source of the Anthropic Terraform provider accepts three arguments, and none of them is required. `betas` is a List of String, `max_items` is a Number, and `source` is a String. A block may set all three, some of them, or none. The provider that contains this data source is in public beta.

```hcl
data "anthropic_beta_skills" "example" {
  betas     = []
  max_items = 10
  source    = "custom"
}
```